**Where can I adjust tool arguments before my tool runs?**

My `call` method is getting cluttered with code that tidies up the incoming arguments. Does the Anthropic Ruby SDK have a hook that runs earlier?

**Answer:** Override `#parse` in your `Anthropic::BaseTool` subclass. It pre-processes the tool call arguments prior to `#call`, so the preparation can live in its own method.

```ruby
class CalculatorInput < Anthropic::BaseModel
  required :lhs, Float
  required :rhs, Float
  required :operator, Anthropic::InputSchema::EnumOf[:+, :-, :*, :/]
end

class Calculator < Anthropic::BaseTool
  doc "i am a calculator and i am good at math"
  input_schema CalculatorInput

  def parse(value) = value

  def call(expr)
    expr.lhs.public_send(expr.operator, expr.rhs)
  end
end
```

The `parse` shown here simply returns `value`, so put your own pre-processing in its body. Overriding `#parse` is your choice, whereas `input_schema` must be specified.